To reproduce last year's results on translating folk poetry, an independent scholar reruns her evaluation script, and each call to `claude-3-7-sonnet-20250219` fails. Meanwhile, the small translation app that she built on the same model ID has stopped working as well.

The cause is retirement. Anthropic retired Claude Sonnet 3.7 on February 19, 2026, and from then on all requests to it returned an error.

Her two projects have different paths. For the app, the upgrade that Anthropic recommended was Claude Sonnet 4.6, so she replaces the old model ID with that model. For the study, which depends on the original model, the retirement notice said that researchers could request ongoing access through the External Researcher Access Program, described at https://support.claude.com/en/articles/9125743-what-is-the-external-researcher-access-program.